`patch_artifacts.py` in the Claude Security plugin for Claude Code validates every written patch against the user's repository, read-only, and records the result. The check it runs is:

```
git apply --check
```

A patch that no longer applies cleanly is reported and never dropped. The plugin's patch specification gives the reason: the patch was built against the recorded revision, and the working tree may simply have moved since.